Version `0.14.1` of `Anthropic.Bedrock` is the Anthropic C# SDK install for Claude on Amazon Bedrock's `bedrock-runtime` endpoint.

```bash
dotnet add package Anthropic.Bedrock --version 0.14.1
```

Three conditions come with it. A project that also references the `Anthropic` package keeps that package below version 13. The `AWS_REGION` environment variable has to be set, since this version cannot use the region from the AWS configuration file. Anthropic's example that lists available models additionally needs `dotnet add package AWSSDK.Bedrock`.